**Tool descriptions: the leading factor in custom tool performance**

Tool descriptions are by far the most important factor in how well custom tools perform in Claude Managed Agents (beta). Make each `description` extremely detailed: three to four sentences is the target, and a complex tool deserves more. Cover what the tool does, when to use it and when not to, what every parameter means and how it changes the tool's behavior, and any important caveats or limitations. More context improves Claude's judgment of when and how to use the tool.